Diego's team uses Claude Platform on AWS. He wants to see whether the Compliance API is on for their organization, but the snippet a friend sent him points at `api.anthropic.com` with a bearer key, while he works with AWS credentials.

On Claude Platform on AWS, the Get Compliance Settings call keeps the path `/v1/organizations/compliance_settings` but goes to a regional host and is signed with AWS SigV4:

```bash
curl https://aws-external-anthropic.$AWS_REGION.api.aws/v1/organizations/compliance_settings \
    -H 'anthropic-version: 2026-10-21' \
    --aws-sigv4 "aws:amz:$AWS_REGION:aws-external-anthropic" \
    --user "$AWS_ACCESS_KEY_ID:$AWS_SECRET_ACCESS_KEY" \
    -H "x-amz-security-token: $AWS_SESSION_TOKEN" \
    -H "anthropic-workspace-id: $ANTHROPIC_AWS_WORKSPACE_ID"
```

The region appears twice, in the hostname and in the signing string. The access key ID and secret go to `--user`, the session token goes in `x-amz-security-token`, and the workspace ID goes in `anthropic-workspace-id`. The response's `state` field tells Diego whether the Compliance API is enabled.